A records clerk, Joanne, is working through a long regulation with Claude Desktop on Claude for Government, pasting in one chapter after another. She wonders how much of their exchange Claude can actually consider at a single moment, and why the app reports sizes in a unit she doesn't recognize.

What she is asking about is the context window: the amount of a conversation Claude can hold in view at once. It is counted in tokens. A token is a short piece of text, about the size of a word or part of a word.

Window size varies by model. Some offer about one million tokens (1M). When a conversation grows long, Claude summarizes its earlier part to make room, a step the app calls compacting.